**I'm porting Anthropic's orchestration mode example and want to build each turn's messages identically. What sequence does it use?**

User text first, reminders second. In the Python example for the Claude API, orchestration mode (a session switch that makes parallel subagents the default) is announced through `{"role": "system", "content": ...}` entries inside `messages`:

```python
self.messages.append({"role": "user", "content": user_input})
self.messages.extend(self._due_system_messages())
```

The second line adds whatever is owed: the exit notice, the full mode text on entry, or the periodic refresher. Keep this order in your port for two reasons. A mid-conversation system message has to follow a user turn, and appending at the end leaves every cached byte ahead of it unchanged. Check that your model and platform support mid-conversation system messages before relying on them.